**Q: I always key users on `sub`. Same for assertions Claude signs itself?**

No. For Claude-issued identity assertions in Enterprise Managed Auth (Claude connectors, Team and Enterprise plans), your authorization server finds the user by `email`. The `sub` value is opaque, and storing it is optional. Compare the whole address, ignore letter case, and keep dots and plus tags.

Sign someone in by `email` only when your service has verified that user's address, or when the address is on a domain the workspace has verified. Issuer URLs aren't secret, and whoever runs an identity provider can put any address in `email`. Someone could therefore register another customer's issuer URL, or their own identity provider, in a workspace they control.